Naming a specific task is how a user gets work started without first being asked to choose one. The request "Use initiating-coverage, Task 1 for Tesla" identifies the task, Company Research, and the company, so Claude's instruction is to execute that task immediately. The pattern is one of three user request patterns in initiating-coverage, the skill for equity research initiation reports in the anthropics/financial-services GitHub repository.